Downtime shown in hours without a cost by `breakdown-diagnosis`, a `daily-production-report` that prices scrap but calls downtime unpriced, and a blocked line in `quote-build` share one cause: no rate is on file, and onboarding's gaps list names the missing rate without any value. Before reaching that point, the skills look for an `MFG_*` environment variable such as `MFG_BURDEN_RATE`, next for a confirmed rate, and last for a placeholder. This is how the Claude for Manufacturing plugin resolves its commercial rates.